**Serving plugins from a web server, artifact repository, or object store**

To distribute plugins to Claude Desktop on 3P without git on devices, an administrator can publish them as static files. Both `marketplace.json` and the plugin archives it lists must come from the same HTTPS origin, and the marketplace's credential is sent there and nowhere else. Requests follow the app's normal proxy and TLS path. This setup is hosting the plugin marketplace over HTTPS instead of git.